What does a million input tokens cost on the Claude API today, and what does a million output tokens cost? A remembered figure is no substitute for the current one, which Claude Platform publishes in its live documentation as prices per million tokens for input and output. The place to read them is the Pricing page, located at `https://platform.claude.com/docs/en/about-claude/pricing.md`.